A newly hired developer opens a large repository and finds that some modules are explained in detail, others in a single line, and many not at all. His tech lead asks how other companies keep written explanations of their code even and current.

Ramp, a financial operations platform, uses Claude Code for this. According to Anthropic's customer story, Claude Code automatically generates comprehensive documentation across Ramp's codebase. The story says this improves Ramp's documentation process by producing consistent, contextual information that is useful for both current and future development. For the tech lead, the relevant point is scope: at Ramp, Claude Code's documentation covers the codebase broadly, and the output is meant to serve both the engineers working in the code now and later development work.